A reviewer for spreadsheet macros at an accounting firm runs Claude Opus 4.8 to find problems, and a duplicate-merging and ranking stage is planned for next quarter. The developer wonders whether a prompt that mentions later checking must wait until that stage exists.

It needn't wait. A coverage-first prompt, which asks Claude Opus 4.8 to report everything it finds, includes lines like these:

```text
Report every issue you find, including ones you are uncertain about or consider low-severity. Do not filter for importance or confidence at this stage - a separate verification step will do that.
```

Such a prompt can be used with no actual second step behind it. Building the later stage is still worthwhile, because taking confidence filtering out of the finding step often helps. Once the harness (the pipeline around the model) has a separate verification, deduplication or ranking stage, the prompt should say explicitly that the job while finding is coverage, not filtering.